Claude Opus 5.6 differs from Claude Sonnet 5.5 in ways that affect migrating Messages API code. Among other changes, Claude Opus 5.6 has a data retention requirement, its default effort is lower, and it rejects the `between_tools` thinking type. On Claude Opus 5.6, a request should omit `thinking` or set its type to `"adaptive"`.